**I'm writing the on-call runbook for budget pauses. Can step one simply say "increase the budget and the workflow runs pick up again"?**

It needs two exceptions. In Claude Managed Agents (beta), raising or removing a session's budget normally resumes the workflow runs (executions of agent-written, multi-agent programs) that the budget paused. The exceptions are these:

1. **An interrupt also paused the runs.** Changing the budget doesn't resume them. Raise or remove the budget first, then send a `user.message` asking the agent to continue its runs.
2. **The session's usage includes a model with no list price.** Raising the budget doesn't resume the runs. Only removing it does.

Add a units note for whoever is on call: the budget amount is in cents, so "500" is $5.